**Keeping delegated work consistent without prompts**

A team might want delegated work in Claude Code to follow its standards without depending on prompts to restate them. It might also want a frontend reviewer and a backend reviewer to carry different skills, or want a task handled in isolation by an agent with specific expertise. Each of these goals points to the same pattern: a custom subagent that preloads skills through its `skills` field.